A backend engineer at a utility company is planning the sign-in logic for a shared-browsing support tool. Her first sketch has a single kind of session user, and she wonders whether the bill payer and the help desk employee need separate handling.

They do. The Zoom Cobrowse SDK has two distinct roles, customer and agent, according to the `zoom-cobrowse-sdk` skill in Anthropic's knowledge-work-plugins repository. The roles use different integration methods: the customer side goes into the website by CDN or npm, while the agent side uses an iframe, or npm only in BYOP (Bring Your Own PIN) mode. Both roles require a JWT, a signed token, and both follow the same JWT authentication pattern. Her backend returns a customer JWT (`role_type` 1) and an agent JWT (`role_type` 2). The skill calls a demo with only one generic "session" user incomplete for real cobrowse operations.